**Authenticating Claude Code with Workload Identity Federation through environment variables**

To have Claude Code exchange an identity token through Workload Identity Federation using environment variables, two of them have to be present together; one alone isn't used. The pair is `ANTHROPIC_ORGANIZATION_ID` and `ANTHROPIC_FEDERATION_RULE_ID`. Once both are set, this credential outranks any claude.ai login, though a profile named in `ANTHROPIC_PROFILE` is checked first. The exchange itself draws on further federation variables, `ANTHROPIC_IDENTITY_TOKEN_FILE` among them. Cloud sessions, Claude Desktop and bare mode disregard these variables.